Two checks come before planning for Claude Opus 5.5 to keep chatting during a long job on Amazon Bedrock (bedrock-runtime). One is how the application calls the model: it has to use InvokeModel, since Converse is excluded. The other is where it runs: AWS GovCloud is excluded too. An application that meets both conditions can mark the job's tool call as running, declare the wait tool, and deliver the outcome later. On the Claude Messages API, that way of handling slow custom tools goes by the name async tools.